**Q: Our database schema is complicated. In the Claude Cookbook's SQL generation guide, is "self-improvement" the part that deals with that?**

No, the part you want is RAG. The Claude Cookbook guide "Text to SQL with Claude" (published September 23, 2024) assigns the two techniques different jobs.

RAG, short for Retrieval Augmented Generation, is the technique for handling more complex database systems and schemas. Look for the stage called "Implementing RAG for Complex Database Schemas".

Self-improvement concerns what Claude produces: it means iterating on the SQL queries that Claude outputs. It is covered in the next stage, "Implementing Query Self-Improvement". So when the difficulty lies in the structure of your database, start with RAG, and when you want to refine a generated query, turn to self-improvement.